The BioRender integration for Claude requires no additional licensing and carries no setup fees. A user with an active BioRender account can access it by connecting BioRender to Claude and logging in with BioRender credentials, though some workplaces need an admin to turn BioRender on first. Usage is a separate matter: searching is free on all BioRender plans, and drafting a figure counts toward BioRender AI usage.